An account manager has a price request where the material finish is never mentioned and the delivery date appears as two different days. She wants to email the customer, but she isn't sure the shop can make the part at all.

The customer-inquiry-intake skill in the Claude for Manufacturing plugin sets an order for this. Claude records what the request never stated in one register, or list, and what it stated two different ways in another, because the first needs a question to the customer and the second needs a decision. Claude then checks manufacturability against what the plant can build, before asking the customer anything. A hard disqualifier, such as a part outside the size envelope, stops the automated sequence there with a no-bid recommendation; the estimator can override it. Otherwise Claude drafts the questions as a sendable email rather than a checklist.